A nonprofit ends its contract with a donor-tracking vendor, and its office manager wants Claude to stop calling that service from Slack. She also wants to know whether removing the stored key makes the key itself invalid.

Delete Bundle Credential in the Claude Tag beta organization API removes the credential from its Bundle, the set of grants attached to Slack channels or workspaces:

```
DELETE /v1/organizations/claude_tag/bundles/{bundle_id}/credentials/{credential_id}
```

The request deletes the credential along with the access to hosts that it gave. Claude Tag stops sending it within about a minute, so the cutoff may not be immediate.

The deletion does not revoke the secret at the service. If she wants the key itself disabled, that has to happen at the vendor as a separate step. A deletion also cannot be undone, so she should check the `credential_id` before sending the request.